**Onboarding memo for new engineers on our Claude C# codebase**

Welcome. Our services talk to the Claude API through the official Anthropic C# SDK, and the habit to build first is checking which endpoint a feature lives on before writing any code. The ordinary endpoint is `client.Messages.*`, with types from `Anthropic.Models.Messages`. The beta endpoint is `client.Beta.Messages.*`, with types from `Anthropic.Models.Beta.Messages`.

Most daily work stays on the ordinary endpoint. Vision, citations, search results, mid-conversation system messages, and request and response headers are all non-beta. So are the memory, tool search and web search tools, each of which is wrapped in a `ToolUnion` when it joins the `Tools` list:

```csharp
var message = await client.Messages.Create(new MessageCreateParams
{
    Model = "claude-opus-5-6",
    MaxTokens = 1024,
    Tools = [new ToolUnion(new MemoryTool20250818())],
    Messages = [ new UserMessageParam { Content = "Hello, Claude" } ],
});
```

New colleagues sometimes assume that a diagnostic feature must be beta. Cache diagnostics are not. You request them with `Diagnostics = new() { PreviousMessageID = ... }` on a non-beta request, working with `CacheControlEphemeral` and `ContentBlockParam`.

Three features we use do require the beta endpoint:

1. Context editing, which is configured through `BetaContextManagementConfig`.
2. Task budgets, where a `BetaTokenTaskBudget` is assigned to the `TaskBudget` property of a `BetaOutputConfig`.
3. The advisor tool, whose class is `BetaAdvisorTool20260301`.

Both namespaces define a class called `MessageCreateParams`. When a ticket moves a call from one endpoint to the other, change the `using` line so that the class matches the client path being called.